**Q: Reviewing a teammate's pull request, I found `name: .opus5_5` with no quotes around it. What kind of value is that?**

It's a `ClaudeModel` value. Claude for Foundation Models, the beta Swift package that exposes Claude through Apple's Foundation Models framework, identifies models with that type, and you pass one as the `name:` argument. In this line, `auth` holds whatever credential the app has configured:

```swift
ClaudeLanguageModel(name: .opus5_5, auth: auth)
```

The constants compiled into the package mirror the model IDs of the Claude API, so `.opus5` corresponds to `claude-opus-5`. A constant is more than a label, because it also carries that model's capabilities. The package uses those capabilities to determine which request fields to send, since sending a field that a model rejects is a hard error.